The final report of a three-arm validation is organized by traffic class. It covers a Claude API migration to preserved thinking, the check that ties replayed reasoning to its original conversation on models such as Claude Fable 5.1. For each class it sets out, next to one another, three eval scores (baseline, unfixed harness, fixed harness), the token usage, and two drop counts. One count comes from the unfixed harness run with `drop_block`, which drops invalidated `thinking` blocks, and the other comes from the fixed harness run with the same setting.